`result` gives the current state of an outcome evaluation in a Managed Agents session (beta Claude API), where an outcome is a goal set by a `define_outcome` event. It is `pending` before the agent begins work, `running` while the agent produces or revises, and `evaluating` while the grader scores. Four values are terminal: `satisfied`, `max_iterations_reached`, `failed` and `interrupted`. The companion field `completed_at` stays null during `pending`, `running` and `evaluating`, then holds the date-time at which a terminal result was reached.